After a hackathon that ran from 09:20 to 17:45 UTC, Dmitri, the organizer, asks for each participant's total Claude cost for exactly that window. The totals seem to include some activity from before the kickoff and to miss the final rush.

He called the legacy `GET /v1/organizations/analytics/user_cost_report` endpoint, available on Claude Enterprise with a `read:analytics` API key, and did not set `bucket_width`, the parameter that splits results into time buckets. Without it, each row aggregates the whole requested range, and `starting_at` and `ending_at` are each rounded down to the hour. His 09:20 start became 09:00 and his 17:45 end became 17:00.

Choosing whole-hour boundaries avoids the surprise: 09:00 to 18:00 covers the full event in one total per person. For finer detail, `bucket_width=1m` returns per-minute rows; it requires `ending_at` and allows a range of at most 24 hours.